**The MCP Apps Working Group charter is dated May 2026. Does that mean the group only started then?**

No, the group was meeting months before it had a charter. The MCP Apps Working Group held its first meeting on 2025-12-17, while its initial charter was dated 2026-05-21, roughly five months later.

This working group defines, evolves and maintains MCP Apps, the official Model Context Protocol extension for interactive user interfaces. Between its first meeting and its charter, the initial stable extension specification was published (2026-01-26). Use 2025-12-17 when you mean the first meeting and 2026-05-21 when you mean the initial charter.